**Why won't the aia-generation skill accept "AI hallucination" as a risk? It's obviously a real problem.**

The objection is to the wording of the entry. The aia-generation skill, the AI impact assessment workflow in the ai-governance-legal plugin of Anthropic's claude-for-legal repository, lists "AI hallucination" as a bad risk because it applies to every LLM and therefore says nothing about the system under review. The skill's illustrative better version reads: "Model may generate plausible but incorrect legal citations — support agents have no current verification step before sending to customers". That rewrite names the kind of error, the people who handle the output, and the missing check in the deployment, which ties the risk to the design.